**I've handled federal subpoenas for years. If subpoena-triage gives me a rule, I should still confirm it for the specific court before I put it in a letter, right?**

Right, and the skill says so itself. The subpoena-triage skill in anthropics/claude-for-legal calls every rule it outputs a "starting-point heuristic" and says to confirm currency and the local variant before asserting it in writing. Its reasoning is that subpoena practice varies materially. Federal practice under FRCP 45 differs from state equivalents, states differ from one another, and local rules, court-specific standing orders and the subpoena type (trial, deposition or document production) all matter. According to the skill, those variables change objection deadlines, place-of-compliance limits, privilege-log requirements and cost-shifting.